**From an unknown need to a frozen policy**

Finding out what network access an agent needs, without opening everything, starts with a limit. Claude can draft `ceiling.yaml`, but a person signs it using `agentpolicy ceiling sign`. Agents then begin with only `base.yaml` and an empty `policy.yaml` while denials are captured. Every expansion is proved by `grow` against base + ceiling before a Claude reviewer (`review.mode: claude`) approves, narrows or rejects it. Proved diffs from `shrink` and `promote`, merged by a person, drop unused grants and seed later runs. Finally `proposals: false`, `check` in CI and the dispatcher's proofs hold production fixed. This is the six-step openshell-policy design in anthropics/claude-quickstarts.